A network analyst reviewing a rollout plan asks what the terminal coding tool does in the gap between first launch and first sign-in, before any portal configuration has arrived.

In Claude for Government, where the Claude Code command-line tool is in early access, the organization's settings reach Claude Code only after a user signs in. Four required variables in the `env` block of the device's managed settings cover that gap:

```json
"CLAUDE_CODE_DISABLE_NONESSENTIAL_TRAFFIC": "1",
"DISABLE_TELEMETRY": "1",
"DISABLE_ERROR_REPORTING": "1",
"CLAUDE_CODE_DISABLE_OFFICIAL_MARKETPLACE_AUTOINSTALL": "1"
```

Together they keep several things off from the first launch: the release-notes download, update checks, automatic setup of the official plugin marketplace, and usage telemetry and error reporting to Anthropic. All of these stay off after sign-in. The four lines are only part of `env`, whose other variables are required too.